In the middle of a screening outage, an owner at an event-staffing agency disabled the whole feature for the organization, then re-enabled it the next morning. The developer finds her server address and headers intact and the outage warning gone, yet no Claude prompts arrive.

The owner used the broader of two off switches for Inference hooks, the Claude Enterprise feature that gets verdicts from an AI security server. Turning **Allow for your organization** off in **Data and privacy** settings stops all checks and makes the Inference hooks settings unavailable until it is on again. The endpoint configuration, custom headers and signing secret survive, as they do when only **Enforce verdicts** is turned off.

Turning it back on clears a tripped circuit breaker, the stop that follows sustained server failures, and forces **Enforce verdicts** off. Inspection resumes only after someone turns **Enforce verdicts** on again.